Kofi watches birds and wants recent sightings from a public website shown on his phone's home screen. A custom widget in Claude for Android, in beta on the Pro, Max, and Ultra plans, can use an outside website once he taps "Allow" in the Claude app, provided the site doesn't need a key.

The site's rules remain his concern. The person using a widget is responsible for following the terms of the services it uses, including any limits on automated access, so Kofi should read those terms before relying on the widget.

He also wonders about attribution. For some sites that ask for a credit, the widget's page names where the data comes from. He reaches that page by tapping the widget outside its buttons or tapping it in Artifacts.